**Worked example: typing two wallets into Tres Finance**

A Claude Code user with the TRES Finance plugin installed writes, "add wallets to Tres." That phrase is one of the triggers for tres-wallets-upload, the plugin's skill for onboarding several on-chain wallets or exchange accounts into Tres Finance from a CSV/Excel file or from typed input. Requests to onboard, import, upload or ingest wallets, or to connect exchanges, are meant to start it too.

Step 0 comes before anything else. The skill has Claude call `ask_user_input_v0` with:

```
question: "What would you like to add to Tres?"
options:
  - "On-Chain Wallets (Ethereum, Solana, Bitcoin, etc.)"
  - "Exchange Accounts (Binance, Coinbase, Kraken, etc.)"
type: single_select
```

This user picks on-chain wallets, which leads to Step OC-1; choosing exchange accounts would have led to Step EX-1. At OC-1 the skill has Claude use the same tool to ask "How would you like to add your wallets?", offering a CSV or Excel upload or manual entry. The user chooses "Enter manually in a table", so Claude moves to the manual option of Step OC-2.

No HTML widget should appear at this point. The instruction is to request plain text with one wallet on each line, following `Name | Address | Network | Tags (optional)`. The skill's own sample lines are:

```
Treasury Hot | 0xABCD...1234 | ETHEREUM | defi,treasury
Cold Storage | bc1q...xyz | BITCOIN |
```

The second line leaves tags empty. Should the user not know the exact network name, Claude is to say that a best guess is fine and that it will be fuzzy-matched to the correct value of `ParentPlatform`, the platform enum in the TRES schema.